Anti-Pattern 1 in the pitch-deck skill of Anthropic's financial-services repository is titled "Populating Data INTO Placeholder Boxes". It describes replacing the guidance text of a template's colored instruction box (yellow, orange and so on) with real data while keeping the colored box. The skill calls this wrong because the box is itself the placeholder and only indicates what content goes there. Its recognition test is a populated slide that has large colored rectangles filled with data text.